The "Frameworks Reference" is a file, `references/frameworks.md`, inside the competitive-analysis skill of the Market Researcher agent plugin in Anthropic's GitHub repository anthropics/financial-services. Under the heading "2x2 Matrix: Common Axis Pairs by Industry", it lists pairs of dimensions that commonly serve as the two axes of a 2x2 matrix, a grid whose two axes divide it into four quadrants. Five industries are covered, with two pairs apiece: Technology/SaaS, Consumer/Retail, Financial Services, Healthcare and Industrial.